Students using a chemistry homework helper wait for a long explanation to arrive in one piece. Its Java developer wants the explanation to appear progressively and needs the method name and imports.

For the Claude Messages API, the Anthropic Java SDK method is `createStreaming`, called on `client.messages()`. It returns a `StreamResponse` of `RawMessageStreamEvent` objects and is opened in a try-with-resources block. The two types come from different packages:

```java
import com.anthropic.core.http.StreamResponse;
import com.anthropic.models.messages.RawMessageStreamEvent;

try (StreamResponse<RawMessageStreamEvent> streamResponse = client.messages().createStreaming(params)) {
    streamResponse.stream()
        .flatMap(event -> event.contentBlockDelta().stream())
        .flatMap(deltaEvent -> deltaEvent.delta().text().stream())
        .forEach(textDelta -> System.out.print(textDelta.text()));
}
```

Here `params` is the `MessageCreateParams` describing the request. `StreamResponse` belongs to `com.anthropic.core.http`, while the event type belongs to `com.anthropic.models.messages`.